The Superdesign plugin, listed in the Claude marketplace for designing or redesigning frontend UI, presentations and marketing graphics, names three things it works with. According to the listing, it "Uses approved slide outlines, project context, and branchable drafts you refine." The slide outlines are described as approved, and the drafts are described as branchable, with the user being the one who refines them.